**Limiting images in a long conversation with preserved thinking**

A client that keeps image volume down by resizing stored turns, removing old pictures or documents, or swapping them for placeholders is altering history, and the Claude API checks replayed `thinking` blocks against that history. Resizing should happen when the media enters the application. Images generated by a tool are best delivered within that tool's `tool_result`, which puts them where server-side context editing is able to clear them. Changing earlier media on the client shows up as pattern `media_stripped`, with kind `blocks_removed` or `blocks_modified`.